**Splitting up a case's elapsed time**

Follow one eval case from start to finish. It waits locally for a semaphore to admit it, sends a request to the Claude API that fails, sleeps through a backoff, retries successfully, and then has its output post-processed. The sum of all these stages is total wall-clock time, which may be stored on its own if useful. Only one stage, the last request that succeeded, belongs in the model-latency column.